**Q: I assume the brand strategy skill in Automations.app's Search Console Skills plugin tells me how much extra traffic a strategy will bring. Right?**

No, the listing rules that out. The skill, `sc-brand-portfolio-strategy`, assesses three cohorts (groups) of search queries: brand, non-brand and ambiguous. The purpose of that assessment is to choose an organic-search growth strategy. According to the Claude marketplace listing from Automations.app, the skill does this "without claiming hidden queries or incremental lift." It therefore makes no claim about incremental lift, meaning added results attributable to the strategy, and none about hidden queries either.